A dental supply distributor's IT lead wrote a one-line rule in the team wiki: if the private link between Claude and the order system carries a "Beta" label, shut it down after a leak. That rule reads the wrong signal.

The link is a research preview MCP tunnel in claude.ai, and the **Beta** badge does not decide the leak response. An Owner opens the tunnel's page from **Organization settings > Tunnels** and goes by the banner or token displayed there. The banner "This is a beta tunnel" leads to steps that archive the tunnel permanently. "Use connect tokens for this tunnel" or a **Beta token** leads to a different set of steps, including rotating an exposed Beta token. The badge only tells the Owner to start with the research preview response, so the wiki rule could archive a tunnel unnecessarily.